Some agencies need an extra allowlist entry when they connect Claude Desktop to Claude for Government. The requirement applies when Anthropic has given the agency a custom host. In that case, access for the app and for the browser has to extend beyond the custom host to a second one, whose name the Anthropic representative can provide: the standard Claude for Government host.